Successful responses look tidy in the admin scripts of a pottery-class marketplace, because the developer picks fields and sets the output style with flags. Failures are handled by a separate parsing function that she wrote by hand and would like to delete.

The `ant` CLI for the Claude API has a matching pair of flags for error responses. `--transform-error` is the counterpart of `--transform`, and `--format-error` is the counterpart of `--format`. Each works like its partner but acts on what the API returns when a call fails.

```bash
ant beta:agents retrieve --agent-id "$AGENT_ID" \
  --transform-error error.message --raw-output
```

Here `--transform-error` keeps only the `error.message` field, and `--raw-output` removes its quotes. The CLI still prints the method, URL and status first, and it falls back to the whole response body when `--transform-error` matches nothing.